**Letter to a new product manager about the Claude memory tool**

You asked what to say when a team proposes an agent that "remembers things." Here is how I sort those proposals.

Start with the purpose. The memory tool, which stores information in files that outlast a conversation, is the feature to consider in three cases. The agent has to hold project context over several sessions; it should apply lessons from past interactions, decisions, and feedback to new tasks; or it is meant to build up a knowledge base gradually.

Next, budget engineering time. Claude can create, read, update, and delete files in its memory directory, but the tool is client-side. Claude issues requests for those four operations, and our application is what executes them, so someone has to write that handler.

Maturity is rarely the obstacle. The tool is provided by Anthropic, has stable status, and works with all Claude 4 and later models. A proposal built on `claude-opus-5-6`, `claude-sonnet-5-6`, `claude-haiku-5-5`, `claude-fable-5-2`, or `claude-mythos-5-2` is covered, as is one on `claude-haiku-4-5-20251001` or `claude-opus-4-5-20251101`.

Teams outside the Claude API have stable access as well. On the Amazon side that means Amazon Bedrock, Amazon Bedrock (bedrock-runtime), and Claude Platform on AWS. Claude Models on Google Cloud supports it in both the Anthropic managed and Google managed forms, and Microsoft Foundry supports it too.

If someone asks about ZDR (zero data retention), give the answer with its limit attached: the memory tool is eligible, and restrictions apply to Covered Models. Retention of the memories themselves is our decision, since the storage sits on our side.